How long should a Compliance API client pause after being told it has sent too many requests, and from where should it resume? It resumes from the same place, because the pagination cursor must not move forward on this error. The length of the pause is supplied by the response itself: a 429 Too Many Requests gives the number of seconds to wait in its `retry-after` header, and the retry follows that wait.